**Q: I'm new to YAML. I want the Claude apps gateway to send a custom header whose value is just a number, and another that says true. Can I type them in as they are?**

Put quotes around them. An upstream's `headers:` map in `gateway.yaml` holds the fixed headers that the Claude apps gateway adds to requests for that upstream, and the values are text. A number, `true`, or `false` has to be quoted so that YAML reads it as text:

```yaml
headers:
  x-team-id: "42"
  x-internal: "true"
```

The header names above are only illustrations. Whatever you send, each value must be printable ASCII with no space at the beginning or the end. Using `headers:` requires Claude Code v2.1.277 or later on every gateway replica.